When a usage limit fills in Claude for Government, the user's access pauses and stays paused until that limit resets. A person who wants to know how much of their personal allowance is already spent, or when the next reset happens, can find both in their own account pages in the web portal, called the Account portal. The tab that displays them is **Usage**.